An ES module can run before the Zoom Video SDK for Web script has loaded, and the Zoom plugin's remedy is a `waitForSDK()` function that waits for the `WebVideoSDK` global. An ad blocker can also block the `source.zoom.us` CDN; the domain should then be allowlisted, with mirroring or self-hosting as a fallback only where permitted and where versions can stay in sync. These two problems are the causes the plugin gives for "WebVideoSDK is not defined" and "ZoomVideo is not defined".

```javascript
function waitForSDK(timeout = 10000) {
  return new Promise((resolve, reject) => {
    if (typeof WebVideoSDK !== 'undefined') {
      resolve();
      return;
    }
    const start = Date.now();
    const check = setInterval(() => {
      if (typeof WebVideoSDK !== 'undefined') {
        clearInterval(check);
        resolve();
      } else if (Date.now() - start > timeout) {
        clearInterval(check);
        reject(new Error('SDK failed to load'));
      }
    }, 100);
  });
}

await waitForSDK();
const ZoomVideo = WebVideoSDK.default;
const client = ZoomVideo.createClient();
```